Sofia sends managers a monthly list of Claude usage by employee, and each month she strips out deleted accounts in a spreadsheet before sharing it.

The Claude API can drop those rows itself. On `GET /v1/organizations/analytics/user_usage_report`, setting `exclude_deleted_users=true` omits rows for users who are marked `deleted: true`. The default is false, which is why they have been appearing.

```http
GET /v1/organizations/analytics/user_usage_report?starting_at=2026-03-01T00:00:00Z&exclude_deleted_users=true&limit=100
```

Her export script needs one check. A page may contain fewer than `limit` rows with this option on, so a short page doesn't signal the end of the data. The script should paginate as usual with the response's `has_more` and `next_page`, passing `next_page` as the `page` parameter. The endpoint is a legacy report for Claude Enterprise plan organizations and requires an API key with the `read:analytics` scope.